A country-office employee who handles hotline complaints reads that Prosper Global tested Claude on community feedback. He is curious what was meant to happen after the testing and whether staff in jobs like his would get access.

Prosper Global is a global humanitarian organization, and its Community Accountability Reporting Mechanism (CARM) lets the people it serves ask questions, make suggestions or report problems. When its customer story appeared on claude.com, CARM was still piloting Claude and checking results case by case. The planned next step was to move CARM from testing into a real rollout by taking the shared project to feedback staff in more countries. That project is a shared Claude Project holding the CARM grading guidance and standard prompts. It is intended to give feedback staff, whom Prosper Global calls focal points, consistent translation, theme tagging and a suggested severity grade without building the setup themselves.